**Cowork cloud sessions and connector metrics in the Claude Enterprise Analytics API**

Some Cowork sessions execute in the cloud, in environments that Anthropic manages, rather than on the user's own machine. The Claude Enterprise Analytics API has counted connector use in these cloud sessions unevenly over time, and two dates mark the changes.

The first is November 9, 2026. In user activity, `connectors_used_count` tallies successful connector calls made in cloud sessions, but for earlier dates most of those calls are missing. The field is affected in two objects: `cowork_metrics` and `chat_cowork_unified_metrics.sessions`. The second holds figures for Chat and Cowork unified, which brings Cowork's features into claude.ai chat. The newest available day can also read low until the following day's data comes in.

The second date is December 14, 2026. Before it, most cloud connector use is left out of `distinct_connectors_used_count` in those same two objects, and out of each connector's `distinct_user_count` and `unclassified_call_count` in connector usage. A user can consequently show connector calls alongside zero distinct connectors on one day. On December 14 these numbers can climb, while `read_call_count` and `write_call_count` can drop because some calls shift into `unclassified_call_count`.

Neither change is applied backward, since earlier dates are not restated. In an organization that runs cloud sessions, a step in the chart at either date can occur with behavior unchanged, so totals on opposite sides of a date should not be compared.

One field has no cutoff. In connector usage, `distinct_session_connector_used_count` can miss many cloud sessions on any date, in both `cowork_metrics` and `chat_cowork_unified_metrics.sessions`.